**Coverage questions and discovery questions**

A coverage question asks for many facts, each verified against an authoritative source, so the reading is mandatory. The orchestrator pattern in Claude Managed Agents (beta), where a frontier model plans and cheap workers read, does best on this kind. The Claude Cookbook example pairs `claude-fable-5-1` as planner with `claude-sonnet-5-5` workers by default and checks twenty facts about ten national parks. A discovery question hides one answer in a big search space, in the style of benchmarks like BrowseComp. There a frontier model's search intuition counts for more, and the gap narrows.